**API version 2026-10-21 on Google Vertex from TypeScript**

Support for API version 2026-10-21 came to Anthropic's TypeScript package for Google Vertex as a breaking change. An app that moves from a 0.x release of that package to a 1.x release therefore crosses this break. The release that introduced it was version 1.0.0 of the Anthropic TypeScript Vertex SDK, dated 2026-10-21.